The following Claude API message is a 400 `invalid_request_error` about effort changing during a conversation:

```text
messages.{i}: output_config.effort '{level}' differs from the '{current}' in effect before it; effort cannot change when thinking is disabled on this model. Use effort '{current}', or enable thinking.
```

It occurs when a per-message effort change sets another level while thinking is off. In the text, `{level}` is the differing level and `{current}` is the one in effect before it. "Thinking is disabled" covers both the `"disabled"` and `"between_tools"` thinking types.